**Q: What's D7 for, if D5 already fixes the problem?**

In the 8D report drafted by the root-cause-capa skill of the Claude for Manufacturing plugin, D7 (Prevent recurrence) is the system-level change that ensures the class of problem cannot return. D5, the chosen corrective actions, fixes this particular problem, while D7 stops the whole class. The skill's examples of D7 changes are incoming hardness verification on the material concerned, a controlled-print process, and a calibration alarm that actually fires. Each is a change meaning the mechanism behind the defect cannot reach a part again.